# Worked example: a Zoom reporting job that cannot read a past meeting

Suppose a developer has a Zoom app using the S2S (server-to-server) OAuth flow, and its job of fetching a report on a past meeting keeps failing. She turns to the REST API preflight runbook from the partner-built Zoom plugin in Anthropic's knowledge-work-plugins repository.

She starts by requesting a fresh token with the runbook's command:

```bash
curl -X POST "https://zoom.us/oauth/token" \
  -H "Authorization: Basic $(printf '%s:%s' "$ZOOM_CLIENT_ID" "$ZOOM_CLIENT_SECRET" | base64)" \
  -H "Content-Type: application/x-www-form-urlencoded" \
  -d "grant_type=account_credentials&account_id=$ZOOM_ACCOUNT_ID"
```

The `Authorization: Basic` header holds the base64 of `ZOOM_CLIENT_ID:ZOOM_CLIENT_SECRET`. The content type is `application/x-www-form-urlencoded`, and the body sets the grant type to `account_credentials` along with her account ID. A token comes back.

Next she looks at scope and account context. The runbook says to verify that the token contains the required scopes, and to check app and account permissions when an operation is admin-level or account-level. She finds a scope missing and adds it. Because the runbook says to re-authorize after scope changes, she does so before testing again.

The call still fails, so she examines the identifier. Her code sends the numeric Meeting ID, which the runbook associates with many standard meeting operations. Some past-instance, recording and report operations use the Meeting UUID instead, and the documentation for her endpoint mentions a UUID. The UUID she holds contains a `/`. The runbook's rule for a value containing `/` or `+` is to URL-encode it carefully, with double-encoding where needed, so she switches identifiers and encodes the value accordingly.